A contractor building a parts-ordering assistant for an elevator-repair firm wants the agent server to run on the firm's own infrastructure. She has looked around for a sign-up button and found only a notice about access.

What she needs is self-hosted Claude Managed Agents, in which your own server runs the agents and an inference provider, such as the Claude API, answers its model calls. Access is by request: the route is to contact your Anthropic account team.

A new request may be unnecessary if she already belongs to a Claude Console organization that has access. In that case she signs in to the Claude Console at https://platform.claude.com, switches to that organization, and reloads the page that showed the notice. If none of her organizations has access, the Anthropic account team is the contact.